HTML comments in CLAUDE.md have been handled differently since Claude Code 2.1.72. When the file is auto-injected, comments in this form are hidden from Claude:

```html
<!-- ... -->
```

The hiding is tied to auto-injection. If CLAUDE.md is read with the Read tool, the comments remain visible.